Starting a Westlaw Deep Research run through the CoCounsel Legal plugin takes a legal research question and, optionally, as many as 3 jurisdictions. The question goes in `query`, a required string, and the jurisdictions go in `jurisdictions`, a list of strings such as `["California", "New York"]`. What comes back is an initial `status` and a `conversation_id`. The `cocounsel-legal:deep-research` skill makes this request with the following MCP tool:

```
legal_research_start_deep_research(query, jurisdictions)
```